`claude doctor` can report a problem with how entries are written in Claude Code's sandbox domain lists, such as `sandbox.network.allowedDomains`, the setting that pre-allows outbound domains for sandboxed commands. The message reads as follows:

```
Sandbox network domain entries have unreliable spellings
```

The command prints a fix along with this report, and the remedy is to apply that fix.